**Keeping IdP requests direct when hostnames go to the proxy**

A Claude apps gateway can route identity provider requests through the forward proxy even though `use_proxy: true` was never set, passing each provider hostname along without resolving it first. To keep those requests direct, opt out in `gateway.yaml`:

```yaml
oidc:
  use_proxy: false
```

The mode behind this behavior is proxy-only egress, which requires v2.1.277 or later. A proxy that connects anywhere it's asked removes the gateway's SSRF guard for the requests it carries.